Fast rejection is the recommended way to block `fonts.googleapis.com` and `fonts.gstatic.com`, the optional Google Fonts hosts that artifacts in Claude Desktop and claude.ai request when they load a typeface. With a fast rejection, the font request fails immediately and the artifact renders in a fallback typeface. A silent drop instead delays the first render of the page.